The Resolume Arena MCP Server is the official Resolume MCP server, and it appears as a plugin in the Claude marketplace on claude.com. Its listing sums it up in one line: "Control Resolume Arena using natural language." With the server in place, AI assistants can control Resolume Arena in real time. There is one stated version requirement, which is Resolume Arena 7.26 or later.